**Is each block hashed separately in Claude prompt caching? I'd like to swap out one few-shot example in the middle and keep the cached entry at my marker.**

That swap gives you a different hash, so the old entry at the marker no longer matches. Claude prompt caching uses a cumulative prefix hash: it covers everything from the start of the prompt up to and including the block that carries `cache_control`. Changing any block at or before that breakpoint, whether it's the first block, your middle example or the marked block itself, changes the hash on the next request. Content after the breakpoint isn't part of that hash. If the example will keep rotating, move it behind the breakpoint so the marked prefix stays identical between requests.